A SQL syntax error can come from using a keyword or function that belongs to a different dialect. `SAFE_DIVIDE` is found only in BigQuery, while BigQuery lacks `ILIKE`, the case-insensitive matching operator used in this PostgreSQL expression:

```sql
column ILIKE '%pattern%'  -- case-insensitive
```

Those two cases are the illustrations that the `sql-queries` skill uses when it directs Claude to look for dialect-specific syntax after a syntax error. The skill belongs to the Data Analyst plugin in anthropics/knowledge-work-plugins.